Four to five printed pages is the target length for an earnings preview that is delivered as one HTML file and reads well both on screen and on paper. The file is self-contained: its CSS is embedded rather than pulled from external stylesheets, its layout is responsive, and `@media print` rules supply the print styling. The charting library, Chart.js, is fetched from a CDN to draw the interactive charts. This format is specified by the report template of the S&P Global earnings-preview-beta skill in the anthropics/financial-services repository.